UTC is the timezone a routine runs in when its schedule names none, in Anthropic's oncall-kit for putting Claude in an incident channel. A morning post scheduled as a bare "9am" would therefore fire at 9am UTC. To avoid this, every schedule should state its zone, as in "9am {{TZ}}", with the placeholder replaced by the team's timezone. The instruction comes from `templates/routines.md`, the kit's file of paste-ready standing work.